Claude's responses in a permit-filing tool for contractors mix plain text with requests to act in a browser. The first draft hands every content block to the browser code, and the developer needs a reliable test for which blocks are meant for it.

Blocks for the browser toolset (beta, Anthropic Python and TypeScript SDKs) are recognizable by two fields: their type is `tool_use`, and their `toolset_name` matches the driver's. The driver, `browser`, is the developer's subclass instance of `BetaAbstractBrowserToolset20260801`. A loop that runs without the SDK's tool runner filters `response.content` in Python like this:

```python
calls = [
    block
    for block in response.content
    if block.type == "tool_use" and block.toolset_name == browser.toolset_name
]
```

The TypeScript condition is `block.type === "tool_use" && block.toolset_name === browser.toolsetName`. There the block's field stays `toolset_name`, while the driver's property is `toolsetName`. An empty list ends the loop.